**I assumed Anthropic SDK middleware was read-only, basically an observer for logging. If I need to change a request I have to swap out the HTTP client, right?**

No, middleware can make changes. Each middleware registered on an Anthropic SDK client sits in the path of the traffic in both directions. While the request is heading out, a middleware may simply look at it or substitute a different request. When the response comes back, the same choice applies: inspect it and pass it along, or return a replacement. A logger that only reads values is one valid use, but the hook also supports rewriting, so changing a request or response doesn't require a custom HTTP client.